**Sometimes my `organization_id` gives a 400 and sometimes a 404. What's the difference?**

On the Get Connector Request endpoint (`GET /v1/organizations/connector_requests/{directory_connector_id}`, in the beta Connectors API for Claude Enterprise), `organization_id` lets a `read:org_audit` or `read:compliance_org_data` key created for all of a parent's linked organizations read a child organization. The two status codes point to different problems.

A 400 means the format is wrong: the value is neither an organization UUID nor an `org_`-prefixed ID. A 404 means the format was fine but the organization can't be read, either because it is not a child of the key's parent organization or because the Connectors API is not available there.